**The doc tabs button in Claude Docs**

The doc tabs button opens the list of a doc's tabs, which Claude Docs keyboard instructions call "doc tabs" to keep them distinct from the Tab key. Using it from the keyboard starts with Escape to leave the text, followed by Return on the button (Enter on Windows keyboards). Focus may not land on a doc tab right away; in that case, press Tab until you reach the list. One exception applies: when the list of doc tabs is already shown beside the text, the doc tabs button doesn't open it.